# How to sync a Claude organization plugin marketplace from gitlab.com

These steps connect a gitlab.com project to a plugin marketplace, which distributes plugins to members of a Claude Team or Enterprise organization. GitLab sync is in beta, and Cowork and Skills must both be enabled.

## Prepare
- You need the Owner or Primary Owner role to add a GitLab configuration.
- The project on gitlab.com must be private or internal.
- Create a personal, group, or project access token. Its user needs at least the Reporter role on the marketplace project and on any plugin source projects on the same host. A legacy (scoped) token needs at least `read_api`, while a fine-grained personal access token needs Project: Read, Branch: Read, and Repository: Read.

## Add the GitLab configuration
1. Find GitLab and click "Connect," or "Add instance" if your organization already has a GitLab instance.
2. Enter a display name, the hostname `gitlab.com`, and the access token. The hostname can't be edited afterward.
3. Click "Add configuration." A connection test runs immediately.
4. Optionally, enter a path such as `platform/claude-plugins` under Project path and click "Test sync access" to confirm the token can read the project.

## Add the marketplace
1. Open Organization settings > Plugins & skills and click the "Marketplaces" tab.
2. Click "Add," then "Sync from GitLab."
3. Enter the project's HTTPS URL in GitLab repository URL. Nested subgroups work.
4. Leave Sync automatically on if pushes should trigger a sync.
5. Choose the Default access for the marketplace's plugins, then click "Create."

Before the marketplace is created, Claude reads the default branch and validates the marketplace file. The new marketplace is named after the project path.